To have Claude Opus 5.6 search the web and discard irrelevant results with code before reading them, a Python developer declares one tool and nothing more. The environment that runs the filtering code is set up by the Claude API for each request, which is why the code execution tool is absent here:

```python
client = anthropic.Anthropic()

response = client.messages.create(
    model="claude-opus-5-6",
    max_tokens=4096,
    messages=[
        {
            "role": "user",
            "content": "Look up recent electric vehicle sales figures and rank the top three markets.",
        }
    ],
    tools=[{"type": "web_search_20260318", "name": "web_search"}],
)
print(response)
```

This behavior is called dynamic filtering, and the tool version that enables it in this call is `web_search_20260318`.